**Q: I was about to pick Server-to-Server OAuth for my Zoom chatbot, but a teammate says that app type can't do chatbots. Is she right, and what do I pick?**

Your teammate is right. The `build-zoom-team-chat-app` skill in the partner-built Zoom plugin warns not to use Server-to-Server (S2S) OAuth, because S2S apps don't have the Chatbot/Team Chat feature. It states that only General App (OAuth) supports chatbots. To create the correct kind of app for Zoom Team Chat, go to the Zoom App Marketplace at marketplace.zoom.us, click Develop → Build App, and select General App (OAuth).